A team without an eval can still get some view of whether a speed change altered its Claude API application's answers. The method is to take a sample of real inputs, collect what the application produced before and after the change, and read the two sets together. This costs little, though it does not turn the change into a confirmed win. In `/claude-api latency-optimize`, comparing old and new outputs side by side is the example given of the cheapest check available.